**Decision guide: which data does your freeform agent need in the Agent SDK workshop?**

In Anthropic's Agent SDK workshop, the freeform breakout describes data for six tool categories, which are `knowledge`, `schedule`, `support`, `ops`, `code` and `memory`. Match your scenario to a category, then prepare what that category expects.

**Your scenario is built on articles or documents.** Choose `knowledge`. Supply `knowledge_base.json`, `documents.json`, or both. The two files share one shape:

```json
[{"id": "...", "title": "...", "body": "...", "tags": ["..."]}]
```

**It revolves around meetings and dates.** Choose `schedule` and write `calendar.json`:

```json
[{"date": "YYYY-MM-DD", "time": "HH:MM", "title": "...", "attendees": ["..."], "notes": "..."}]
```

**Customers and tickets, or services and alerts, are the subject.** The `support` category covers customers and tickets. The `ops` category covers services, alerts and runbooks. Both read JSON files from the data directory.

**The material is a codebase.** Choose `code`. JSON files in the freeform data directory are not how this category gets its input. Point `DATA_DIR` at a real directory of code.

**You want the `memory` category.** There is nothing to write beforehand, because `memory_store.json` gets created automatically at runtime.

**A second decision is whether to write or copy.** When another breakout in the workshop is close to your use case, copying its data directory is the easiest route. For example, `cp ../customer-support/data/* .` copies the customer-support breakout's files. After the copy, edit the JSON until it matches your scenario.